**New to this. I want one "bundle" plugin that exposes a skill another plugin in my marketplace already defines. How?**

That is a meta-plugin, and Claude Code supports it through a symlink in its `skills/` directory pointing at the sibling plugin's skill:

```bash
ln -s ../../shared-plugin/skills/foo ./skills/foo
```

Because the target sits elsewhere in the same marketplace, Claude Code replaces the link with the skill's actual content when it copies your plugin into its cache. On Windows, create the link with `mklink /D` from an elevated Command Prompt, or turn on Developer Mode. Be aware that installs from a local path, or from a `command` source in its default `copy` mode, skip links like this one, since they keep only symlinks inside the plugin's own directory.